A customer support lead shares a queue with the privacy team and often has to find a particular ticket or look back at its history. She asks a teammate which parts of the Claude add-on for their privacy platform relate to that work.

Her teammate points to the DataGrail plugin in the Claude marketplace. Five of its 24 listed tools concern privacy requests and tickets:

- `get_privacy_request_center`
- `get_request_policies`
- `search_tickets`
- `search_opt_outs`
- `get_ticket_activity_log`

Two carry "ticket" in their names, `search_tickets` and `get_ticket_activity_log`, and these match her two needs most closely by name. Tickets also appear in the plugin's description: DataGrail's listing gives syncing ticket status information into other project tools as an example of the privacy operations tasks that the plugin automates within Claude.